**From held streams to repeated requests: elicitation in MCP**

In the Model Context Protocol (MCP), a server sometimes needs more information before it can finish a tool call, and it asks the client through elicitation. When the proposal SEP-2322 (Multi Round-Trip Requests) was created on 2026-02-03, many SDKs handled this in-line and asynchronously. The proposal sketched the habit in Python-style pseudocode:

```python
def my_tool():
  do_work()
  await elicit_more_info()
  do_more_work()
  return tool_result
```

The `await` line suspends the tool until the client answers. Only afterwards does the tool call response go out, on the SSE stream that the original request opened. The arrangement suits a server that runs as a single process or that can guarantee sticky routing of requests.

Replacing SSE with a bidirectional stream was one candidate remedy, and the authors turned it down on three grounds. It would have complicated the wire protocol, needing HTTP/2 or HTTP/3 for example. It offered nothing to environments where long-lived connections are unavailable. Fault tolerance issues would also have remained.

The accepted design changed the programming model instead. The server ends the first call by stating what input it needs, and the client sends a new call that carries the answers. SEP-2322 conceded that this is less appealing to write than the `await` version. In return, a server that began as a single stdio process can become a multi-process remote server without major rewrites, and MCP has one recommended approach to elicitation.

SEP-2322 reached Final status and is preserved as accepted. Requirements changed after finalization appear in the current MCP specification and its changelog.